**Q: How do I start the Feature Development Plugin's workflow? Is a description required?**

Use the `/feature-dev` command, which launches the guided 7-phase workflow of Anthropic's Feature Development Plugin (`plugins/feature-dev` in the `claude-plugins-official` repository). You can follow the command with a description of the feature:

```bash
/feature-dev Add user authentication with OAuth
```

The description is optional, so the command also works alone:

```bash
/feature-dev
```

Either way, the command guides you through the entire process interactively. The workflow asks questions and waits for your input at several points, for example when it needs answers to its clarifying questions or your choice of architecture.